`.read()`, `.text()`, and `.json()` pull in the entire body of a `.with_streaming_response` response at once in the Anthropic Python SDK. A fourth method, `.parse()`, reads the body into the object that the called method ordinarily returns. Until some reading method runs, the body remains unread. With the async client, put `await` in front of all four.

```python
# client is an Anthropic() instance
with client.messages.with_streaming_response.create(
    max_tokens=1024,
    messages=[{"role": "user", "content": "Hello, Claude"}],
    model="claude-opus-5-6",
) as response:
    print(response.text())
```